**T-Mix: a flexible wireless plan and the systems behind it**

T-Mix is a T-Mobile offering that lets customers personalize their wireless plans more freely and pick the benefits that matter most to them. It launched nationwide on November 5. Anthropic's December 17, 2026 article about T-Mobile reports that the company brought T-Mix to life in just a few months, with Claude helping engineers work across complex systems.

The difficulty lay in what sits behind a plan. Each customer interaction at T-Mobile depends on thousands of interconnected systems, ranging from commerce and orders to partner integrations and provisioning. To build T-Mix, teams had to rethink three things: the way plans and benefits are configured, the way orders are processed, and the way different systems cooperate across digital channels and stores.

T-Mobile's engineering teams approach this kind of complexity by first asking Claude for a knowledge graph, which is a map of how a system works and what it connects to. They consult the map before altering any code, to learn how neighboring applications behave and to find dependencies. Most of this happens in Claude Code, in the terminal engineers already use.

On T-Mix, Claude served two groups. Product and design teams used it to review requirements and shape the experience, while engineers used it to write, change, test, and refine code. The article credits these capabilities, together with T-Mobile's modernized technology and engineering expertise, with making the launch possible in months.

Jeff Simon, T-Mobile's Executive Vice President and Chief Information Officer, said in the article: "One of the most exciting ways that we're using Claude is to deliver new value propositions to our customers faster and easier than ever before."